**A dependency bot opened a PR moving our Anthropic Java SDK to 3.0.0. What should I review before merging?**

Review three things. They apply to all the Claude client SDK and `ant` CLI versions released on October 21, 2026, and Java SDK 3.0.0 is one of them.

1. **Default API version.** These releases send API version `2026-10-21` by default. The guide "Migrating to API version 2026-10-21" shows how to upgrade.
2. **Other breaking changes.** The new versions also have breaking changes that don't depend on the API version, so reviewing the API version alone is not enough. They are covered under "SDK and CLI changes."
3. **License.** The releases are licensed under Apache 2.0 instead of the MIT License.

Treat the PR as a migration and test it before merging.